Midway through a run on an extremal problem, a combinatorialist was told that a bound had been proved and the target raised to a sharper one. The rounds ended without the sharper bound. He wants to know which statement the draft now stands on, and whether the sharper one has been dropped.

The `/math-proof:siege` skill of the math-proof Claude Code plugin lets its judge, the directing sub-agent, raise the goal to a more significant statement once it is proved. The SELECT BRIEF covers his case: if a goal was proved and a later, raised goal was not, the draft's main claim is the proved goal. The raised goal is still open to effort, because concrete routes toward it may still be committed, each as a query asking a worker to write the full rigorous proof.